**Q: To save context, I trim old tool results out of the history before each Messages API call. Is that still OK on Claude Opus 5.6?**

By default, that kind of edit returns an error, because conversations on Claude Opus 5.6 need to be append-only. Whenever you send a thinking block back, the Claude API runs a prefix check, which confirms that everything before the block is unchanged: the `system` prompt (`system_` in Ruby, `System` in C# and Go), the `tools` (`Tools` in C# and Go), and the earlier messages. A trimmed message that sits before a returned thinking block counts as a change. A request that fails the prefix check gets a 400 error saying "bound to a different conversation" by default. Add new content at the end of the conversation and leave earlier turns as they were.